Settings in Claude for iOS, in the app's refreshed look, opens from the side menu. Open that menu and tap the gear, or tap your initials or photo. From Settings, tapping "Appearance" leads to the appearance options, including "Response font." If Appearance isn't shown, "Response font" is on the main Settings list.